**Comparison: judgment pitfalls and connector pitfalls in the content-strategy skill**

The gotchas reference for the content-strategy skill, part of Anthropic's Small Business plugin in the anthropics/knowledge-work-plugins GitHub repository, names seven pitfalls. Five are errors of judgment about sales data, and two are technical failures in the connectors that supply that data.

The five errors of judgment are confusing correlation with causation, ignoring low-velocity high-margin products, relying on seasonal benchmarks that don't fit the niche, missing the composite picture of "what's selling," and not accounting for inventory constraints. Each leads to a poor recommendation about what to promote.

The two connector pitfalls instead stop the analysis, and they differ in cause and timing.

| | QuickBooks | PayPal |
|---|---|---|
| Pitfall | Profile not set up before first use | Rate-limiting on repeated calls |
| Cause | New users often skip the business profile setup (industry, business name) | `list_transactions` is called multiple times in rapid succession, such as when looping through date ranges |
| When it shows | On an attempt to pull P&L (profit and loss) data | Partway through an analysis |
| Error | `profile_info_required` | 429 errors, which PayPal may return |
| Cost if unhandled | A dead-end error frustrates the user | Without retry logic, the skill fails mid-analysis rather than degrading gracefully |

The QuickBooks failure comes from missing account information, so the skill addresses it with a check made before the data request. The PayPal failure comes from how quickly calls are made, so the skill addresses it with a wait, a retry and a fallback offer.